Volunteers at a community radio station copy one playlist-planning agent definition from show to show, and the developer is hunting for the field where each show's login to the task tracker should go. In Claude Managed Agents that field does not exist on the agent. A connection to an MCP (Model Context Protocol) server is configured in two places. The agent's `mcp_servers` array says which server to reach, using `type`, `name` and `url`, and it has no auth field. The OAuth credentials live in a vault, a credential store that Anthropic manages, and the vault is attached through `vault_ids` on the request that creates the session:

```json
{
  "agent": "agent_abc123",
  "environment_id": "env_abc123",
  "vault_ids": ["vlt_abc123"]
}
```

Because of this split, the definition that the volunteers copy carries no secret, and each show's session brings its own vault.